**Following progress and opening a pull request from a Slack thread**

Two links are available at the end of a coding task delegated from Slack: one leads to the full session for reviewing the changes, and the other goes directly to opening a pull request. Before that point, status updates appear in the thread while the work is under way. This reporting is part of the Claude Code and Slack integration, which Anthropic announced on December 8, 2025.